**How do retries show up in a Claude Code trace?**

*Q: When Claude Code retries an API call, which attempt does the request ID on the span refer to, and where can I see the other attempts?*

The IDs on the `claude_code.llm_request` span describe the final attempt. `request_id` is that attempt's API request ID, and `gen_ai.response.id` repeats the same value. `client_request_id` is the client-generated `x-client-request-id` of the final attempt. The span's `attempt` attribute gives the total number of attempts made for the request, so a value above 1 means it was retried. Each retry attempt is also recorded as a span event named `gen_ai.request.attempt`, which has its own `attempt` and `client_request_id` attributes. All of this needs Claude Code's tracing beta enabled.